A product director joins an incident channel late, with teammates spread across continents, and has a minute to understand a graph. A cryptic metric name and an unlabelled clock would cost her that minute.

The charts reference of Anthropic's claude-tag-oncall plugin sets wording rules for every chart Claude posts. Each one has a one-line caption whose first part is the takeaway, followed by the time window and the source. Every number in a caption also appears in the message text, so text and charts never disagree.

Titles are in plain words that name the finding, never the metric id, and the date goes in the title. The axis shows absolute times, and one timezone is used throughout and named. The director can therefore read the finding first, see which day and window it covers, and know which clock the times are on.